The `cold-start-interview` skill of the `employment-legal` plugin (anthropics/claude-for-legal) reads `~/.claude/plugins/config/claude-for-legal/employment-legal/CLAUDE.md` and acts on what it finds. A missing file starts the interview. A file containing `<!-- SETUP PAUSED AT: -->` leads to a greeting and an offer to resume from that section. `[PLACEHOLDER]` markers without a pause comment mean the template was never completed, so the skill offers to start fresh or resume where the placeholders begin. A fully populated file means setup is skipped unless `--redo` is given.